The Scale tier allows up to 4,000 requests per minute on Claude's Message Batches API, 500,000 batch requests in the processing queue, and 100,000 batch requests per batch. A batch request is one part of a Message Batch. An organization that needs higher limits contacts sales through the Rate limits page of the Claude Console (`platform.claude.com/spending/rate-limits`). On Claude Models on Google Cloud (Anthropic managed) and Claude Platform on AWS, the route is **Request higher limits** on that page, if it appears.